**Checking that Claude can get around a Skill folder**

Sending real requests is the way to confirm that Claude can move through the directories of an Agent Skill. Claude treats the folder as it would a filesystem, following the paths that the instructions give. A path written with backslashes is the form to avoid, and a path such as `reference/guide.md` is the form to use. Two authoring practices cover this: testing file access patterns, and writing every file path with forward slashes.